Grafana's Claude-powered intelligent assistant answers natural-language questions about observability data. Anthropic's article "What are the key benefits of transitioning to agentic coding for software development?" gives the sample question "What's causing latency spikes in the checkout service?" and describes what follows. Claude automatically identifies relevant metrics, constructs appropriate queries in the PromQL and LogQL query languages, correlates data across systems, and presents actionable insights.